**For an edited allowlist entry, how do I get the before and after values from the Compliance API?**

Use three optional fields on the activity `org_ip_restriction_updated`, listed by `GET /v1/compliance/activities`.

- `ip_range` is the affected range as it is after the change, for example "192.0.2.0/24". It is absent when the change was not to an individual range, and for activities recorded before the field was added.
- `previous_ip_range` is the range before the change. It is absent unless the range itself was changed.
- `ip_range_active` is `true` if the range is active after the change and `false` if it is saved but inactive. It is absent when the change did not turn the range on or off.

An update that only deactivates a range therefore has no `previous_ip_range`.